**Two installs in one cluster, one of them stopped**

Consider a Claude Enterprise MCP tunnel with two Helm installs in the same cluster, where one is stopped. Before a certificate authority (CA) is revoked, both must be checked, each under its own install name and cluster context. A Docker Compose equivalent would mean visiting each deployment directory separately, while an added host simply shares its first host's CA. Collecting these values is the step called "List the CAs in use", which prints a CA fingerprint for every install. On research preview tunnels it applies as of release 3.0.0.